The data retention status of Claude's computer use tool is ZDR eligible, where ZDR stands for zero data retention. That eligibility has a condition attached: restrictions apply to Covered Models. The tool itself is client-side, so the screenshots and files it produces are captured in the developer's environment and stored there. Anthropic is not the party capturing or storing them.